**Q:** Back when I used Claude Sonnet 4.5 on Amazon Bedrock, I had 200k tokens to work with. I've been telling my team that 200k is simply the ceiling for Claude on Bedrock. Still true?

**A:** It's true for some models only. On the `bedrock-runtime` endpoint, the context window depends on which Claude model you call. Four models have a 200k-token context window: Claude Opus 4.5, Claude Opus 4.1, Claude Sonnet 4.5, and Claude Haiku 4.5. Claude 4.6 and later models have a 1M-token context window on that endpoint. A separate limit applies alongside the window: Bedrock caps request payloads at 20 MB, and large documents or many images might reach that cap first.